# Worked example: log labels for Zoom Video SDK session events

A developer writing a C++ app on the Zoom Video SDK for Windows wants readable log text for leave reasons and network status. The names below match the Windows API reference in the partner-built Zoom plugin for Claude (anthropics/knowledge-work-plugins).

The file includes three headers for the main SDK objects. `zoom_video_sdk_api.h` supplies `CreateZoomVideoSDKObj` and `DestroyZoomVideoSDKObj`, `zoom_video_sdk_interface.h` supplies the entry-point interface `IZoomVideoSDK`, and `zoom_video_sdk_delegate_interface.h` supplies `IZoomVideoSDKDelegate`. It also includes `zoom_video_sdk_def.h` for structures and enums. The macro `USING_ZOOM_VIDEO_SDK_NAMESPACE` brings in the namespace; `using namespace ZOOM_VIDEO_SDK_NAMESPACE;` is the alternative.

```cpp
#include "zoom_video_sdk_api.h"
#include "zoom_video_sdk_interface.h"
#include "zoom_video_sdk_delegate_interface.h"
#include "zoom_video_sdk_def.h"

USING_ZOOM_VIDEO_SDK_NAMESPACE

const char* leaveLabel(ZoomVideoSDKSessionLeaveReason reason) {
    switch (reason) {
    case ZoomVideoSDKSessionLeaveReason_EndByHost:          return "EndByHost";
    case ZoomVideoSDKSessionLeaveReason_HostEndForAll:      return "HostEndForAll";
    case ZoomVideoSDKSessionLeaveReason_KickedByHost:       return "KickedByHost";
    case ZoomVideoSDKSessionLeaveReason_Timeout:            return "Timeout";
    case ZoomVideoSDKSessionLeaveReason_SessionIdleTimeout: return "SessionIdleTimeout";
    case ZoomVideoSDKSessionLeaveReason_Default:            return "Default";
    }
    return "";
}
```

The function `leaveLabel` is the developer's own, and its six cases cover every value of `ZoomVideoSDKSessionLeaveReason`. `Timeout` and `SessionIdleTimeout` are distinct values, as are `EndByHost` and `HostEndForAll`, so each gets a separate case.

A matching function for `ZoomVideoSDKNetworkStatus` needs five cases: `ZoomVideoSDKNetworkStatus_Good`, `ZoomVideoSDKNetworkStatus_Normal`, `ZoomVideoSDKNetworkStatus_Poor`, `ZoomVideoSDKNetworkStatus_Bad` and `ZoomVideoSDKNetworkStatus_Connecting`. A switch that handled only the four grades from `Good` to `Bad` would leave `Connecting` without a label.